# Design note: the layers between GitHub and a Claude Tag session

For Claude Tag to work on code from a Slack channel, several separate conditions must hold. Each has its own place to check.

**The GitHub App installation.** This is the upstream layer: the app's repository selection comes before any grant made in Claude. It is managed at `claude.ai/admin-settings/source-control`.

* An organization missing from the list needs the app installed. The **Add organization** button beside the **GitHub** heading does that, and it is labeled **Connect** until a GitHub account is connected.
* A row marked **Needs permissions** is waiting on a GitHub organization owner, who approves the install on github.com through **Review permissions**. For an admin who lacks that GitHub role, the **Not the GitHub owner? Send instructions** link opens a dialog where **Copy message** copies a request to pass to an owner.

**The grant to the channel.** Granting a repository makes it available to clone. It doesn't load anything.

**The request.** Code enters a session only once a request names the repository.

**The thread.** A thread can be stale, whereas a new one picks up every configuration change.

Although the installation is upstream, diagnosis doesn't begin there. When Claude says it has no GitHub access or can't find a repository, check the grant first, a fresh thread second, and the installation third. That order also applies to a channel where GitHub worked before and then stopped.